**I'm new to this and nervous. If I mess up a big batch change on my Etsy listings with the Claude plugin, I can get my old prices back, right?**

Right. The Bulk Edit Listings for Etsy plugin in the Claude marketplace includes a skill named undo-bulk-edit, which undoes a bulk edit of Etsy listings and puts back the old prices, tags or materials. It is meant for the moment a seller says undo, revert or go back, or says that a bulk change was a mistake, so asking in those plain words fits its intended use.